When a Claude Code request runs out of time, the detail that decides how to troubleshoot it is whether the text refers to your internet connection. A timeout that brings up the connection belongs with network errors, while one that says nothing about it belongs with server errors. In both cases the message Claude Code displays is `Request timed out`.